# Worked example: recovering a stuck Claude Tag thread

Priya administers Claude Tag for her team's Slack workspace. A colleague, Tomas, reports that he asked Claude for a summary in a project thread, saw the working indicator appear under his request, and never got a reply.

**Narrowing it down.** Priya sees that Claude is answering normally in other channels and threads. She scrolls through Tomas's thread for a notice that it was muted or that someone stopped Claude's response, and finds neither. That combination identifies a stuck session: the session behind this thread hasn't replied and hasn't posted an error. Workspace-level fixes don't apply, so she leaves the app installation alone.

**Weighing a restart.** A silent session may still be working through a long task. Restarting abandons whatever it was midway through, and that work can't be resumed, so Priya treats the command as a last resort. Tomas could also open a new thread and restate the request. He prefers to stay in the existing thread and accepts losing the partial work, so he sends:

```
@Claude !restart
```

The command archives the stuck session and starts a fresh one that rereads the thread. A follow-up message in the same thread should now get an answer.

**When it happens twice.** Tomas repeats the request, and it stalls on the fresh session as well. At this point the right step is to send feedback from that thread so that Anthropic can investigate.